**Save** on the Seats page of the Claude for government tenant admin portal checks the new allocation against the billing account's pool. The check is made per seat tier, across all of the account's organizations. If together they would hold more seats than the pool has for a tier, the save is rejected. More seats for a pool come from contacting Anthropic.